**Can the LogRocket plugin for Claude Code pull analytics numbers, or only replays?**

It handles analytics as well. Among the six tools in the LogRocket plugin for Claude Code is `build_metric`, which queries LogRocket analytics data directly. You ask for a metric in plain language, as in this example prompt from the plugin's marketplace listing:

```
Build a metric showing page load times for /dashboard over the past month
```

That prompt names the measurement (page load times), the page (`/dashboard`) and the time range (the past month). Sessions are handled by separate tools, `find_sessions` and `watch_sessions`.